Priya leads a small product design team, and every few weeks she opens the live app and finds a button with the wrong corner radius or a panel padded differently from the spec. Nobody broke the rules on purpose. Small departures simply slipped through review, and she only notices them after release.

Claude Cowork has a use case built for this, called design system drift review. "Drift" means the gap between what a team's design system prescribes and what actually appears in the product. Claude checks shipped screens and open pull requests (PRs) against the team's design system and flags each place where they depart from it. The use case takes about 15 minutes. Because it covers both production screens and unmerged PRs, Priya sees what has already gone out and what is about to.